Claude Desktop on 3P can reject the callback at the end of an identity-provider sign-in because of the callback's referrer. The authorization URL's host is accepted as a referrer, and other hosts are accepted once an administrator lists them. The app log is the place to look first, since it records which host was rejected. The administrator copies that hostname into a space-separated list inside `inferenceIdpOidc`, the OpenID Connect provider object available since version 2.7032.0. The list is the `additionalRedirectReferrerHosts` attribute.